An affiliate manager named Tobias has inherited a Voluum account full of campaigns he didn't set up. He would rather ask plain questions about it than learn where every screen is. What can he do by typing ordinary sentences?

The Voluum plugin's listing in the Claude marketplace names four kinds of work, all done in natural language. Tobias can query campaigns, offers, landers and traffic sources. He can run reports and break them down. He can manage automation rules. He can also optimize paid-traffic campaigns. These are the listing's own claims about the plugin, which connects Claude to Voluum, the performance-marketing tracking and analytics platform. To start, he adds the plugin to Claude and then writes his request in everyday words, such as asking which offers and traffic sources the account contains, or asking for a report.